**Q: I snapped a few phone pictures of the broken part, one's pretty blurry, and we have the manual as a PDF. How does the Claude for Manufacturing breakdown skill use those?**

The breakdown-diagnosis skill in Anthropic's Claude for Manufacturing plugin reads photos for visible damage, leaks, wear, part numbers on the failed component and readings on the machine's own display. It instructs Claude to describe what is visible and never to assert a diagnosis from an unclear image, so the blurry picture should not be the basis for a stated cause.

For the manual, the skill matches the fault code and symptom to the manufacturer's troubleshooting tree and cites the page. It also sets an order of trust: "A manufacturer's stated tolerance beats an inference."